**Hourly cost breakdown from the Claude Admin Cost API: possible?**

No. The Admin Cost API (`cost_report`) supports a single time granularity: `bucket_width` set to `1d`. A bucket is a fixed interval of aggregated data, so here each bucket covers one day. One request holds at most 31 buckets, which means 31 days. The Claude Cookbook's Python example builds both rules into its query parameters, where `days_back` is the number of days wanted:

```python
"bucket_width": "1d",  # Only 1d supported for cost API
"limit": min(days_back, 31),  # Max 31 days per request
```

When you need a finer view, the Messages Usage API (`usage_report/messages`) accepts `1h` and `1m` in addition to `1d`. That endpoint reports token usage rather than costs.